Reference implementations for a Model Context Protocol (MCP) SEP must be tracked through linked pull requests or issues, according to SEP-1850, accepted on 2025-11-28. They must also be complete before the proposal is marked `Final`, the last status in the progression that starts at `Draft`. Tracking implementation progress and confirming completion is a duty of the sponsor, the Core Maintainer or Maintainer who champions the SEP.